Remote session transcripts other than Claude Tag, which the Compliance API serves for sessions in the cloud, carry no default retention period. Your users control them by default. For sessions that Claude starts from a chat, your organization's retention policy applies as well. After deletion the Compliance API cannot return them, and the same holds for chat content. If either must survive deletion, under a legal hold for example, export chat, file, artifact and remote session content to your own archive during ingestion.